**Annotated listing: breaking the prefix on purpose with the Python SDK**

A thinking block on the Claude API fails the prefix check when content before it changes. This listing forces such a failure on `claude-opus-5-6`, a model with preserved thinking, to show that a test can detect one.

```python
import anthropic

client = anthropic.Anthropic()
prompts = [
    "How many positive integers below 500 have exactly 6 positive divisors?",
    "How many have exactly 8?",
    "How many have exactly 10?",
]

messages = []
for n, prompt in enumerate(prompts, start=1):
    messages.append({"role": "user", "content": prompt})
    response = client.beta.messages.create(
        model="claude-opus-5-6",
        max_tokens=16000,
        thinking={
            "type": "adaptive",
            "block_binding": {"prefix_mismatch_behavior": "drop_block"},
        },
        system="Answer briefly." if n == len(prompts) else anthropic.omit,  # A
        messages=messages,
        betas=["thinking-binding-controls-2026-08-01"],  # B
    )
    messages.append({"role": "assistant", "content": response.content})  # C
    for entry in response.input_transformations or []:  # D
        if entry.type == "thinking_dropped":
            print(n, entry.path, entry.reason)
```

**A.** `anthropic.omit` leaves `system` out of the first two requests. The prompt appears on the third only, which is the deliberate change.

**B.** The beta header and `"drop_block"` go on every request. With them, the response lists every invalid block instead of stopping at the first. For a real test, send these requests through your own code.

**C.** Appending `response.content` whole keeps the thinking blocks in the history. The prompts are hard on purpose, because with adaptive thinking `claude-opus-5-6` can skip thinking on an easy one. Confirm that the first response has a `thinking` block.

**D.** Requests one and two produce no entries. Request three reports `thinking_dropped` with `prefix_binding_mismatch` for `messages.1.content.0` and `messages.3.content.0`, the thinking blocks that sit after the changed `system`. You may see fewer if thinking was skipped on a turn. If you see none, check that the history holds a thinking block.

Swap `"drop_block"` for `"error"`, and the third request returns the 400 error "The block is bound to a different conversation".